Claude in Chrome, Anthropic's browser extension, can be reached in three ways. The side panel suits work that sits on the page in front of the user when nothing else needs to be open. Claude Cowork is the route when the browser is one step in a longer job. Claude Code is the route when the user is building the site that is being tested.